Catching mislabeled relations in an extracted knowledge graph takes more than endpoint matching, since a wrong predicate between the right two entities would still pass. The added step would be a predicate-similarity check, for example a Claude judge call for each candidate pair. That suggestion comes from the evaluation README of the knowledge graph guide in Anthropic's claude-cookbooks repository, which presents it as something a user would add, given that the current scoring ignores predicate wording.